The **Authorization server** connection type in Claude Tag's Federated agent access relies on your own OAuth 2.0 authorization server. The server accepts Claude's signed identity token as a JWT bearer grant, as defined in RFC 7523, and returns an access token for your APIs. It suits organizations whose APIs are already protected by their own OAuth server and who would rather issue that server's tokens than run a gateway.